**`thinking-binding-controls-2026-08-01`**

The beta header `thinking-binding-controls-2026-08-01` adds two things to the Claude API. On the request, it adds the setting `thinking.block_binding.prefix_mismatch_behavior`, which chooses what happens when a thinking block fails the prefix check. On the response, it adds the `input_transformations` array. The prefix check runs on models with preserved thinking, such as Claude Opus 5.6 and Claude Sonnet 5.5. A block fails it when `system`, `tools`, or an earlier message changed after Claude produced the block, or when a thinking block between others was left out or moved.